**Lecture note: what a `deny` verdict does and where it stops**

In file checks, an Inference hooks feature in beta for Claude Enterprise organizations, an AI security server judges some member uploads on claude.ai. Not every organization can use them; those on a HIPAA-ready Enterprise plan are one example.

**The effect.** With **Check files** and **Enforce verdicts** on, outside shadow mode and inside the rollout percentage, `deny` refuses the upload. Anthropic doesn't store the file or pass that upload to Claude. The other verdict, `allow`, lets the file proceed as usual.

**First limit: time.** The verdict is due within the **File verdict timeout (ms)** that the organization sets. If the server doesn't answer, **Failure handling** determines the result.

**Second limit: scope.** A deny applies to that upload. Suppose a member adds a code file in the unified Claude experience, where the app usually reads such a file itself and sends its text with the message. The text gets no file check and can be stored before the server answers. Should the app upload a copy as well, denying the copy might not stop the text. Only a prompt check can see that text (or pasted and voice text), which is why **Check prompts and tool calls** should remain on, even though a long text might be seen in part or not at all.

**Third limit: explanation.** The member usually reads the server's `deny_reason` and then the organization's custom blocked prompt message. Some screens and older app versions can show a general error or nothing, and the member might need to remove the file before sending.

**Fourth limit: intent.** File checks aren't a hard boundary. A member who sets out to get around them can.